A core facility analyst has trained a model on an atlas without using its cell type names. Now he wants it to learn those names, and he wants to keep the result for datasets that arrive in later months.

The scvi-tools skill in the bio-research plugin of Anthropic's knowledge-work-plugins repository handles this in its label transfer workflow. A scANVI model, which transfers cell type labels to new data, is initialized from the trained, unlabeled scVI model `scvi_ref` with `from_scvi_model`. The call sets `labels_key` to the `cell_type` column and `unlabeled_category` to `"Unknown"`. Training then runs with `max_epochs=50`, and `.save()` stores the model for later use.

```python
scanvi_ref = scvi.model.SCANVI.from_scvi_model(
    scvi_ref,
    labels_key="cell_type",
    unlabeled_category="Unknown"
)

scanvi_ref.train(max_epochs=50)

scanvi_ref.save("scanvi_reference_model/")
```